**Why MCP configuration edits seem to be ignored**

An edited MCP (Model Context Protocol) server entry that has no effect in Claude for Desktop can be explained by how the app was restarted. Clicking the window's close button leaves the application short of a full exit, so the updated server configuration is not applied. The remedy is a full quit of Claude for Desktop, for example with Cmd+Q on macOS or the system tray's "Quit" option on Windows and Linux, followed by reopening it.